**Two steps between a Claude structured output and usable PHP data**

After a Claude PHP SDK request with a raw JSON schema returns, the schema-shaped data is still a string inside the message content. Step one is to pick out the block that holds text and to fail with an exception if there is none. Step two is to decode that string into an associative array.

```php
$found = array_find(
    $message->content,
    static fn ($block): bool => $block instanceof \Anthropic\Messages\TextBlock,
) ?? throw new \RuntimeException('No text block was returned.');

$data = json_decode($found->text, associative: true);
var_dump($data['demo_requested']);
```

The search can use `array_find()` over `$message->content` for a `\Anthropic\Messages\TextBlock`, and the decoding is done by `json_decode()`.